**Q: Every Monday I open the Analytics dashboard in claude.ai and copy figures into a slide by hand. Can code do this kind of reporting for Claude Enterprise?**

Yes, through the Analytics APIs. The Analytics dashboard in claude.ai shows how people use Claude in a Claude Enterprise organization, and the Analytics APIs are how a program reports on that subject.

Get the credential before writing the reporting job. For Claude Enterprise that is an Enterprise Admin API key, which works with the APIs that its scopes cover. If the slide also needs token usage and cost, those figures come from a different API with a similar name, the Usage and Cost Analytics API.